**Plugin setting and Marketplace default conditions in Claude Tag**

Plugin setting and Marketplace default are the two conditions that look at `not_available` when you add a plugin to a Bundle through the Claude Tag API (beta, Claude Enterprise organizations only). The first fails if an administrator set the plugin itself to `not_available`. The second fails if the plugin has no organization-wide setting and an administrator set its marketplace's default to `not_available`. Both hinge on an administrator's choice. A plugin that displays `not_available` only because no one selected a setting remains addable.